**Making a CI security scan search harder or run more agents**

For a more intensive search of pull requests, at higher cost, switch `change_scan_effort` from its default `low` to `high` in the Claude Security plugin's GitHub Action. On pull requests that setting overrides the general tier, which `scan_effort` holds as `low`, `medium` (the default) or `high`. The lead session has its own scale of `low`, `medium`, `high` (the default), `xhigh` and `max`, chosen with `model_effort`. Up to 8 scan agents run concurrently unless `scan_agents` gives another whole number between 1 and 256.

```yaml
        with:
          change_scan_effort: high
```